Anthropic's article "Common workflow patterns for AI agents—and when to use them" (March 5, 2026) advises designing the aggregation strategy before implementing parallel agents. In a parallel workflow, several agents run independent tasks at the same time and their results are merged. The article raises three possible ways to merge them: take the majority vote, average the confidence scores, or defer to the most specialized agent. Settling on a synthesis plan first prevents a team from collecting conflicting outputs that it cannot resolve.